**Q: First time writing a tool for a self-hosted Managed Agents worker in Python. Is there a class to build, or will a function do? And where does it actually execute?**

A decorated function does the job. With the Python SDK for Claude Managed Agents (beta), write an async function and decorate it with `@beta_async_tool`, imported from `anthropic`:

```python
from anthropic import beta_async_tool


@beta_async_tool
async def get_order_status(order_id: str) -> str:
    """Look up an order in the internal fulfillment system by order ID."""
    # Runs on the worker host: call anything the sandbox can reach.
    return f"Order {order_id}: shipped"
```

The docstring describes the lookup. The body runs on your worker host, so it can call anything the sandbox can reach; replace the placeholder return with the real query. Two steps remain: register the function through the `tools` factory of `EnvironmentWorker`, and declare a `custom` tool with the same name on the agent.